**Q: My understanding is that Claude's Dart and Flutter plugin also handles plain terminal programs, not just Flutter apps. Correct?**

Yes. One of the skills in the Dart and Flutter plugin for Claude, dart-build-cli-app, is aimed at Dart command-line interface (CLI) applications. It covers five topics: architectural patterns, entrypoint structure, exit codes, stream routing and subprocess spawning. The skill is meant for tasks such as building CLI tools and console utilities. A developer writing a Dart console utility who needs to decide how the entrypoint is structured, or which exit codes the program returns, is working in the area that dart-build-cli-app addresses.